Long novels are the hard case for a literary translation service whose backend is written in Go. The finished translation of some books runs past 128,000 tokens, the usual cap on a batch request's output, so the developer translates them in halves and joins the pieces.

Extended output, a beta feature of Claude Platform's Message Batches API (the API that processes Messages requests asynchronously in bulk), lifts that cap to 300,000 tokens. The developer sends the `output-300k-2026-03-24` beta header and raises the output parameter. Its name depends on the SDK: `MaxTokens` in Go and C#, `maxTokens` in Java and PHP, and `max_tokens` otherwise.

Extended output works only on the Message Batches API, and the model must have a batches ceiling in the output limits table. Claude Opus 5.6 and Claude Sonnet 5.6 fail above 128,000 output tokens even with the header.